For crash detection, every Claude for M365 pane with a tool call in progress gets a record shared at the device-profile level rather than kept per user. It notes when the call started, which add-in build started it, the conversation ID, a random pane ID, the Office app and version, and whether extra script protection was on. The tool is named, except that connector tools and tools the add-in does not have get a fixed label. Excel, Word, and PowerPoint records include the document's path or URL if it had one when the add-in opened. The IndexedDB database is `claude-office-inflight`.